The AI Capabilities and Limitations course on Claude Academy uses the word "AI" in a narrow sense: it means generative AI. Before covering the four core properties (Next Token Prediction, knowledge, working memory, and steerability), the course draws a line around the term and addresses how generative AI differs from other forms of AI.